**How do I change the repos, files and vaults attached to a Claude Managed Agents deployment? Any limits I should know about?**

Two parameters of the beta Update Deployment endpoint (`POST /v1/deployments/{deployment_id}`) handle this. The `resources` array holds session resources, which can be GitHub repository, file or memory store resources, up to a maximum of 500. The `vault_ids` array holds vault ID strings such as `vlt_011CZkZDLs7fYzm1hXNPeRjv`, up to a maximum of 50.

Each one is a full replacement, so send the complete list you want the deployment to have, including entries you mean to keep. An empty array or null clears either field, and omitting the field preserves it.